After a brewery's developer moved all HTTP calls into a shared client, the job that marks Claude projects by taproom stopped working. Every call now returns `404`, even for projects that were labeled last week. The shared client sets special headers only on its first call.

That job uses project tags, which are in beta in the Admin API, and the beta header must go with every request. Its value is:

```
ce-project-tags-2026-10-09
```

Without it, the endpoints aren't available to the request, and the response is `404`. The fix is to have the client attach the header on each call. To confirm, the developer lists the tag keys with the same Admin API key and headers. If that still returns `404`, the organization may not have access to project tags, or the key may be for a parent organization.